A solo developer is building an agent that drafts market reports. Most steps are ordinary, but she wants stronger judgment at the end, before a report goes out, and cannot afford the most capable model for the whole run.

The advisor strategy on the Claude Platform fits this case. As Anthropic's August 2026 cost guide describes it, a smaller model like Sonnet calls a frontier model at key moments, such as evaluating work before it ships. The guide says the advisor tool lets a smaller model consult a frontier model only when it hits a wall.

The cost effect follows from that split. Most of the task runs on the smaller model, and the developer pays for the larger model only where its judgment is applied.